# Client tools and server tools in the Claude API

The Claude API handles tool calls in two ways, depending on who runs the tool. A client tool is executed by your code: Claude emits a `tool_use` block, your application does the work, and a `tool_result` block carries the output back. A server tool needs none of that. Claude runs it internally and folds the results straight into its response, with no additional user interaction required.

Both kinds of call live inside ordinary conversation messages. Some APIs keep tool use separate or add special roles such as `tool` or `function`. The Claude API instead builds tools into the `user` and `assistant` message structure. A message holds an array of blocks of type `text`, `image`, `tool_use`, and `tool_result`, divided between the roles as follows:

| Role | What it carries |
|---|---|
| `user` | Client content and `tool_result` blocks |
| `assistant` | AI-generated content and `tool_use` blocks |

A single response can mix the two kinds of tool. It may contain a client `tool_use` block next to a `server_tool_use` block, the block that records a server tool call, and the latter may have no result block. That server call is unfinished, and its result block shows up in a later response.

Failures follow the same split. When a client tool fails, your code reports it by returning a `tool_result` block with `is_error` set to `true`. For server tools you send no `is_error` result. If web search runs into a network issue, for example, the API places the error inside that tool's result block, and in most cases Claude carries on with a different approach or an explanation for the user.